**Seeing customer-paid traffic from the operator's side**

An operator running an app with Linked billing (Claude Platform OAuth, beta) can still track how much Claude API traffic a customer generates when the customer's organization pays for it. Every request that names the profile counts in its usage, whoever pays. After a customer-billed request, then, two counters go up and the cost figure holds still: **Requests** and **Tokens** increase, **Your spend** does not. All three are in the Claude Console on the User profiles page, https://platform.claude.com/customers/user-profiles.